**Keeping, checking and ending an MCP webhook subscription**

A webhook subscription has to be renewed, watched for failed deliveries and eventually removed, and the client SDK handles all three. To renew, it repeats `events/subscribe` in the background ahead of `refreshBefore`; when the server granted no expiry, these calls become occasional health checks. To spot failed deliveries, it reads `deliveryStatus` whenever it refreshes. To remove the subscription eagerly, it sends `events/unsubscribe` once the caller runs `await sub.cancel()` in the illustrative Python client. This describes webhook mode in the non-normative SDK guidance of MCP SEP-3415 (Events extension, created 2026-10-05).